An engineer at a freight-booking company has just pulled several Claude API calls out of the sandbox where her shipment-tracking agent runs code. A final search for `sk-ant-` still finds a key, and she wonders whether she skipped a step.

She may have skipped nothing. In Claude Managed Agents (beta, header `managed-agents-2026-04-01`), the migration steps for a `limited` cloud sandbox remove only API keys that another organization owns. Keys from the session's organization, meaning the one that runs the session, stay in place. So do keys from trusted organizations, the ones an admin added under **Trusted organizations for sandboxes** in the Claude Console.

To identify the leftover key, she calls the Claude API from outside the sandbox and reads the `anthropic-organization-id` response header. A Claude Code routine token must not be tested, because a valid request starts a run. If the key is her own organization's, removing it is a separate job.